# Why MCP Has Authorization Extensions

The core Model Context Protocol (MCP) specification ships with an authorization framework built on OAuth 2.0. It is designed around the most common situation: a person sits at an MCP client and interactively grants that client permission to access an MCP server on their behalf. For this pattern the core framework works well.

Some deployments do not match that picture, and for them the standard OAuth 2.0 authorization code flow is the wrong fit. MCP authorization extensions exist for these real-world scenarios. They add authorization capabilities on top of what the core specification defines.

Two gaps motivate the extensions.

**No human is present.** Machine-to-machine integrations run unattended. A background service, a CI pipeline or an automated workflow has nobody available to approve a consent step, yet it still has to authenticate. These workloads need a way to do so without an interactive user consent flow.

**Policy is centralized.** Many enterprises run an identity provider (IdP), a central system that enforces policy across all of the organization's applications. If each employee has to authorize every MCP server individually, the process adds friction, and it also bypasses the security controls that the organization already has in place.

The official `ext-auth` repository offers one extension for each gap:

| Gap | Extension |
| - | - |
| No human in the loop | OAuth Client Credentials |
| Centralized enterprise policy | Enterprise-Managed Authorization |

Neither extension is on by default, and each one requires explicit support from the MCP client.